**Our team is arguing about this: one side wants a full review of every Claude Code edit, and the other side barely looks. Where's the sensible line?**

Match the review to the change. A simple one-line change often needs a quick glance at the diff (`/diff` shows the lines removed and added) and nothing else.

Use both a human review and a Claude review in three situations: when the change is bigger than you could hold in your head, when it touches something sensitive or does something destructive, and before you hand the work to a teammate. The human review is you reading the diff. The Claude review is `/code-review`, which examines the change in a clean context and counts against your usage like any other task.